The `"titles"` value of `thinking.display` tells the Claude Messages API to stream thinking titles, which are short status lines about Claude's current work, in place of thinking summaries. This beta option needs a streamed request and the `thinking-display-titles-2026-12-01` beta header. On a request that doesn't stream, the API handles `"titles"` as `"omitted"`. With the Anthropic Python SDK:

```python
client = anthropic.Anthropic()

with client.beta.messages.stream(
    model="claude-opus-5-6",
    max_tokens=16000,
    betas=["thinking-display-titles-2026-12-01"],
    thinking={"type": "adaptive", "display": "titles"},
    messages=[{"role": "user", "content": "Plan a staged rollout of a new search index."}],
) as stream:
    for event in stream:
        if event.type == "thinking":
            print(event.thinking, end="", flush=True)
```